Embedded apps in Claude, which let a partner's tool open inside Claude, began rolling out on November 10, 2026 with a small group of tools from Anthropic's directory. That group included Asana, Canva, Carta, Dropbox, monday.com, Smartsheet, Vercel and Webflow. Anthropic also said at the time that Figma, Harvey and Shopify were building integrations.